**Closing the routes that bypass marketplaces**

Viktor, a systems administrator at a robotics firm, finds wrapper scripts that launch Claude Code with plugins pulled from shared folders and download links, skipping the approved catalogs entirely. The managed setting `disableSideloadFlags` covers these routes.

At startup it rejects:

* the `--plugin-dir`, `--plugin-url`, and `--agents` flags
* the Agent SDK `plugins` option
* folders named in the `CLAUDE_CODE_PLUGIN_DIRS` environment variable

It also acts after startup: if an Agent SDK application adds plugin folders mid-session with the `addPlugins` option, they are refused. Viktor sets the key in managed settings, the policy every machine in the organization reads. The `strictKnownMarketplaces` allowlist doesn't block `--plugin-dir`, which is why the two keys are paired.